Omar wrote a validator for replies from Model Context Protocol (MCP) servers, and its first rule rejects anything that lacks an identifier. A tester then shows him a failure report from a server that his validator threw away as malformed because the identifier was absent.

His rule is stricter than the protocol. In the MCP 2026-07-28 schema, a response indicating that an error occurred is a `JSONRPCErrorResponse`, and its `id` is optional:

```ts
interface JSONRPCErrorResponse {
  jsonrpc: "2.0";
  id?: RequestId;
  error: Error;
}
```

Only `jsonrpc: "2.0"` and `error`, of the schema's `Error` type, are required. The successful counterpart, `JSONRPCResultResponse`, does require its `id`. Omar changes the validator to insist on a `RequestId` for result responses and to accept error responses with or without one.